An HR product asks Claude to turn a written description of a company into an org chart. The natural schema has each employee holding a list of reports who are themselves employees, and the Claude API returns a 400 error.

Recursive schemas aren't supported in Claude structured outputs. Recursion through `$defs` or `definitions` gets the 400 error. A root reference (`"$ref": "#"`) outside them is accepted by the API, yet recursion remains unsupported. To return a tree, use a flat array in which each item names its parent:

```json
{
  "type": "array",
  "items": {
    "type": "object",
    "properties": {
      "name": { "type": "string" },
      "parent": { "type": ["string", "null"] }
    },
    "required": ["name", "parent"],
    "additionalProperties": false
  }
}
```

The application rebuilds the chart from those links, treating a null `parent` as the top.